**One rule set for clicks, forms and embedded resources**

Your list of allowed hosts can cover more than the URLs Claude passes to `navigate`. If the automation library behind your browser toolset driver (Python or TypeScript SDK, beta) supports interception, it calls a function of yours before every request it intercepts. That function is the request hook. Reuse the URL policy's own checking function inside it instead of writing the rules a second time. Coverage is still incomplete. Redirect hops and WebSocket handshakes need a different hook that observes them, and service workers should be blocked because their requests are invisible to this one.